A clinical professor who runs both a housing docket and an immigration docket has spent years refining a separate interview form for each. She wants her students asking her questions, and she wonders where those questions would live if the clinic adopted Anthropic's legal-clinic plugin from the claude-for-legal repository.

The plugin's client-intake skill, run as `/legal-clinic:client-intake`, keeps a question set for each practice area at this path:

```
references/intake-templates/[area].md
```

Each practice area asks different questions, so `[area]` stands for the area that a file covers. Cold-start, the plugin's setup step, populates these files from the intake form or forms that the supervising professor provides. Her part is to supply both forms at that point. A professor who provides no form still gets a working intake, because the skill then uses its own default question sets.